Going from a Claude deployment in Microsoft Foundry to an agent that works, with running code to take away at the end, is the goal of one hands-on workshop on the Code with Claude program. Provisioning Claude in Microsoft Foundry is part of the exercise, as is making a connection to a real Model Context Protocol (MCP) server by way of Claude Code and then building the agent itself. That workshop is titled "Build AI agents using Claude in Microsoft Foundry."